**Where the issuers sit in the list response**

Code that lists an organization's federation issuers on the Claude API finds them in an array inside the response object, not at the top level. That array is the `data` field, and its elements have the type `BetaFederationIssuer`. Beside it is `next_page`, an opaque cursor string when more results exist and null otherwise. These two fields make up the response of the beta List Federation Issuers endpoint, `GET /v1/organizations/federation_issuers`.